A curriculum designer wanted an example of an AI tutor that did more than answer questions, one that kept up with how a student was doing and moved through course content. StudyFetch offered one. Anthropic's May 30, 2024 announcement of tool use for the Claude 3 model family described StudyFetch as an AI-native learning platform that used Claude's tool use capabilities to power Spark.E, its personalized AI tutor. Tool use enables Claude to interact with external tools and APIs. StudyFetch integrated tools for three purposes: tracking student progress, navigating course materials and lectures, and creating interactive user interfaces. According to Anthropic, these integrations let StudyFetch create a more engaging educational environment for students globally.